Atlassian's Jira and Confluence were among the services that could be connected to Claude when Anthropic announced Integrations on May 1, 2025. With that access, Anthropic said, Claude can collaborate with a user on building new products and on managing tasks more effectively. Claude can also summarize and create multiple Confluence pages and Jira work items at once.